**Limits on what the Schedule of Activities includes**

The Schedule of Activities, Section 1.3 of the NIH/FDA clinical trial protocol template, lays out which procedures happen at which study visits. The template, found in the clinical-trial-protocol skill of Anthropic's healthcare GitHub repository, tells writers to include only procedures that contribute to participant eligibility and to study objectives and endpoints. About anything else it says: "Other procedures should be done sparingly and with consideration, as they may add unnecessary complexity and detract from recruitment."